**Q: What does "effort" do in Claude's model menu? I assumed it just swaps in a smarter model behind the scenes.**

It doesn't change the model. Effort is a signal of how hard you want the model you already picked to work. Turn it up and Claude thinks longer, makes more tool calls and checks more of its own work before it answers. Turn it down and Claude takes a quicker, more direct pass, so the response arrives sooner. Capability is controlled by the separate model setting, where you choose among Fable, Opus, Sonnet and Haiku, depending on what your plan offers. Higher effort takes longer and uses your usage limit faster.